**Layout of `src/main.rs` in the Rust MCP tutorial client**

`src/main.rs` holds the Rust client from the Model Context Protocol (MCP) "Build an MCP client" tutorial, and its items belong to three scopes. The single `impl MCPClient` block contains `new`, `validate_tool_output`, `connect_to_server`, `process_query`, `request_model`, `chat_loop` and `cleanup`. The `impl Message` block contains `user` and `assistant`. Outside both blocks sit the free functions `block_type`, `main` and `convert_tools`. Rust accepts these items in any order, provided each one is in the right scope. Two commands check the file:

```bash
cargo fmt --check
cargo check
```